**When a request reaches the Claude API, who is "speaking": me, my team, or just the key?**

That depends on which type of Developer API key the request carried. The three types on Claude Platform act as different identities:

- A **personal key** acts as the person who owns it and carries that person's roles.
- A **service account key** acts as the service account it is linked to.
- A **workspace key**, the legacy type, acts as no one.

So a script running with your personal key is acting as you, with your roles. The same script running with a service account key is acting as that service account instead. The identity comes from the **Linked account** setting chosen when the key was created in the Claude Console.